"List shared line appearances" is the Zoom Phone endpoint listed under Shared Line Appearance in the Zoom plugin's granular scopes reference, a file in the anthropics/knowledge-work-plugins repository that pairs Zoom API endpoints with OAuth scopes. The endpoint has a read scope on the resource `list_shared_line_appearances`, given in one `:admin` version and one `:master` version.

```
phone:read:list_shared_line_appearances:admin
phone:read:list_shared_line_appearances:master
```